Who handles the tunnel token and certificates: the chart or the operator? Anthropic's MCP tunnel Helm chart (MCP tunnels are a research preview on Claude Platform) allows either answer. Letting the chart do it requires a Workload Identity Federation rule scoped to `workspace:manage_tunnels`, after which the chart's setup component takes care of the credentials; this is called programmatic access. An operator who does not want to configure federation takes the token from the Claude Console, generates the certificates, and loads them into the cluster. That second mode is turned on by `setup.enabled: false`.